GitHub, GitLab, Bitbucket, and Azure DevOps are all named as supported in the claude.com marketplace listing for a plugin that brings Qodo coding rules and Qodo pull request review comments into Claude Code. A team that works on any of those four services is therefore on the supported list. The plugin in question is Qodo Skills.